For each new expansion, a role-playing game studio translates an enormous dialogue script with Claude Opus 5.5. One translation is longer than a single response allows, so a programmer wrote glue code that splits the script, calls the model several times and stitches the pieces together.

The ceiling she hit is the 128K-token maximum output of the synchronous Messages API. The Message Batches API offers more room: there, Claude Opus 5.5 can produce up to 300k output tokens when the request carries this beta header:

```
output-300k-2026-03-24
```

Two conditions apply together. The work must go through the Message Batches API, and the header must be present. Synchronous calls to `claude-opus-5-5` stay at 128K tokens. The larger limit is also a beta feature, which the studio should keep in mind when retiring its stitching code.